Before building a Zoom Team Chat or chatbot integration, a developer can pick which kind of sample to work from. The candidates are a minimal webhook bot, a full chatbot sample, an LLM-enhanced bot and a multi-language sample. A quick matrix setting these four shapes side by side, under the columns "Best when", "Strengths" and "Watch-outs", is the sample-comparison reference. It belongs to the Team Chat skill of the partner-built Zoom plugin in Anthropic's knowledge-work-plugins repository on GitHub.